**I already uploaded a custom skill for Claude and now I need to change it. What's the process?**

Work in three steps: enhance, create a version, test. First edit the files in the skill's local directory on your machine. Then upload that directory as a new version under the skill ID you already have. Finally, send a prompt that checks the change.

The Claude Cookbook notebook "Building custom Skills for Claude" (published October 15, 2025) does exactly this with its Financial Analyzer skill. It edits `interpret_ratios.py` inside the `analyzing-financial-statements` folder, uploads the folder with the Anthropic Python SDK, and then tests the result.

```python
from anthropic import Anthropic
from anthropic.lib import files_from_dir

client = Anthropic(api_key=API_KEY)
version = client.skills.versions.create(
    skill_id=financial_skill_id,
    files=files_from_dir("custom_skills/analyzing-financial-statements"),
)
```